To pick a model for a chess-coaching app, a developer runs one test script against five Claude models, changing only the model name and leaving every other setting untouched. The comparison is less even than it looks, because the effort parameter, which steers how much a model thinks under adaptive thinking, has a different default depending on the model.

On the Claude API the defaults are:

| Model | Default effort |
| :-- | :-- |
| Claude Sonnet 4.6 (legacy) | `high` |
| Claude Fable 5.2 | `high` |
| Claude Opus 5.6 | `medium` |
| Claude Sonnet 5.6 | `medium` |
| Claude Haiku 5.5 | `medium` |

So the script ran Claude Sonnet 4.6 and Claude Fable 5.2 at `high` and the other three at `medium`. Setting effort explicitly in each request, or recording the default beside each result, makes clear what was compared.